The owner of a job shop is asked by a customer why the unit price drops so sharply between small and large quantities, and then the customer counters with a lower number. Claude for Manufacturing, Anthropic's reference plugin, has a `quote-build` skill that shows its working, triggered by "price this job" or "the customer came back on price". Material is priced at what the shop actually paid on a named purchase order, not at a standard cost. Labor and machine time are priced against the routing. Setup is re-amortized at every quantity break, so the price curve explains itself, and margin sits on its own line. Before committing to a delivery date, the skill checks it against real shop load. On a counteroffer, it revises the quote in place and records what moved and why, which avoids having four versions in circulation.